While reviewing the plan for a dependency-upgrade bot, an engineer asks whether code that the agent runs could contact the Kubernetes API of its own Google Kubernetes Engine (GKE) cluster.

It could. The standard install of self-hosted Claude Managed Agents lets sandbox pods reach the public internet, and a cluster's API endpoint usually has a public address. To block it, she prints the address, using her cluster's name:

```bash
gcloud container clusters describe my-cluster --format 'value(endpoint)'
```

She lists it under `egress.clusterCIDRs` in `cma-values.yaml`, the sandboxes chart's values:

```yaml
egress:
  mode: publicInternet
  clusterCIDRs:
    - 203.0.113.10/32
```

The chart already blocks `10.0.0.0/8`, `172.16.0.0/12`, `192.168.0.0/16` and `100.64.0.0/10`. Any pod, service or node range outside those four joins the list. In `publicInternet` mode, sandbox code can still send any data that it can read to the public internet, so agents handling sensitive data or untrusted content need a narrower mode, chosen before installing.